`anthropic.Anthropic` and `elevenlabs.ElevenLabs` are the two Python client classes that the Claude Cookbook notebook "Low latency voice assistant with ElevenLabs" instantiates. The first, from the Anthropic Python SDK, sends requests to Claude and is given just an API key. The second handles speech-to-text and text-to-speech, and it receives an API key along with the base URL `https://api.elevenlabs.io`.

```python
import anthropic
import elevenlabs

elevenlabs_client = elevenlabs.ElevenLabs(
    api_key=ELEVENLABS_API_KEY, base_url="https://api.elevenlabs.io"
)
anthropic_client = anthropic.Anthropic(api_key=ANTHROPIC_API_KEY)
```

The two uppercase variables hold the keys for each service.